Citations never appear in a wine-pairing assistant that streams Claude API responses with web search turned on. Its developer opens an empty buffer whenever a block starts and fills it from the fragments that come afterward. Search queries fill in properly, but the buffer for search results stays blank.

The cause is that a server tool's result is not sent in fragments. A server tool is one that the Claude API executes itself, and its result block, such as `web_search_tool_result` for web search, comes whole in a single `content_block_start` event. No deltas follow, so the buffer has nothing to collect.

The fix is to read the result straight from that `content_block_start` event and to keep delta accumulation for the `server_tool_use` call block, which streams `input_json_delta` events when Claude calls the tool directly. Where a tool has its own event names, that tool's documentation page lists them.